No preparatory step is needed to make a `src` folder before placing `main.py` inside it in a Claude Managed Agents (beta) sandbox. The developer states the full destination, and the session builds the missing parent directories on its own. In Python, the entry reads:

```python
{"type": "file", "file_id": "file_ghi789", "mount_path": "/src/main.py"}
```

The agent then reads `/mnt/session/uploads/src/main.py`. The nested destination is carried by the file resource's `mount_path` field.